To stop one custom tool call while the agent's other scripts keep going, a client of Claude Managed Agents with async tools (a beta feature) first checks the call's state. A call that is still awaiting the client's confirmation should be denied, with no result sent. Otherwise the call is ended with an error that is delivered to the script that issued it. That error travels as a `user.custom_tool_result` event whose `is_error` field is `true`.